On Monday the lead of a crossword-puzzle app has to remove a departing backend developer from the company's Claude Console organization, and she wants to predict which hint generators and test scripts will go quiet. She can sort the developer's API keys by type, because the type decides the outcome on Claude Platform:

- Personal keys stop working once their user is removed from the organization.
- Workspace API keys continue to work. The Claude Code workspace is the exception: a key there stops working when the member who created it is removed.
- Service account keys, which act as a non-human identity (`svac_...`), continue to work even if their creator is removed. They stop if the service account is archived.

The Admin API can read existing keys, so she can review them before the removal. Any replacement key has to be created in the Claude Console.